**Q: Anthropic's Shahboz Ibragimov already had working agents in Claude. Why bother moving them to Claude Managed Agents?**

A: He wanted to define each agent once, in one place, and to see every change he had made to it. In his October 2026 article, the Anthropic Japan sales rep described two problems with his earlier setup. He changed agents by asking Claude in whatever chat he had open, so the same skill was being edited from many different conversations. Sharing was also clumsy: teammates got a zip file of his skills and a few Markdown files, which they had to upload to Claude, and then they had to answer a round of setup questions before anything worked. That led him to Claude Managed Agents (in beta at the time), Anthropic's managed agent infrastructure on the Claude Platform.